A backend developer at a travel booking company keeps long customer conversations going through the Claude Messages API, and she wants her error handler to tell the different conversation failures apart without parsing message text. For four thread errors, the API defines a detail object whose only field is `error_code`, so her handler can branch on that single string.

| Object | `error_code` |
|---|---|
| `ThreadAlreadyContinuedErrorDetails` | `"thread_already_continued"` |
| `ThreadContinueInFlightErrorDetails` | `"thread_continue_in_flight"` |
| `ThreadFingerprintMismatchErrorDetails` | `"thread_fingerprint_mismatch"` |
| `ThreadNotFoundErrorDetails` | `"thread_not_found"` |

Each object has one fixed code and carries nothing else. A complete `ThreadNotFoundErrorDetails` object looks like this:

```json
{"error_code": "thread_not_found"}
```

She writes four cases, one per code, and does not look for extra fields in any of them.